Two Haiku models differ on whether Claude's scripts can invoke a developer's tools. With claude-haiku-5-5 they can. With Claude Haiku 4.5 they cannot, although that model accepts the code execution tool at `code_execution_20260120` and later versions. Tool version acceptance and feature support are thus separate matters for programmatic tool calling on the Claude API, and the `capabilities.code_execution.supported` value in the Models API reports the latter.